# Code review: a TypeScript tool runner that logs streams instead of events

A pull request added streaming to an agent built on the Anthropic TypeScript SDK's tool runner (beta), the helper that executes tools when Claude calls them and continues the conversation automatically. The submitted loop was:

```typescript
for await (const event of runner) {
  console.log("event:", event);
}
```

**Finding.** The variable name is misleading. Once `stream: true` is passed to `client.beta.messages.toolRunner(...)`, what the runner yields is a `BetaMessageStream`, a stream object covering one API call. Events live one level down, so a second `for await` is required. The author also wanted each turn's complete message in the log, which `finalMessage()` supplies when awaited on the stream.

**Requested change.**

```typescript
const client = new Anthropic();
// calculateSumTool is defined with the SDK's tool helpers
const runner = client.beta.messages.toolRunner({
  model: "claude-opus-5-6",
  max_tokens: 1024,
  messages: [{ role: "user", content: "What is 15 + 27?" }],
  tools: [calculateSumTool],
  stream: true
});

for await (const messageStream of runner) {
  for await (const event of messageStream) {
    console.log("event:", event);
  }
  console.log("message:", await messageStream.finalMessage());
}

console.log(await runner);
```

**Notes for the author.** The outer loop now walks turns and the inner loop processes each turn's response incrementally. `await messageStream.finalMessage()` gives the accumulated message for the turn just read, and `console.log(await runner)` follows the loop. The option `stream: true` was placed correctly from the start: TypeScript, like Python with `stream=True`, enables tool runner streaming through a request parameter and needs no special method or constructor.